**How to size a thinking window for a tutoring chat in Python**

Goal: let a math tutor on `claude-opus-5-6` retain its recent reasoning while older `thinking` blocks stop occupying context. The tool for this is thinking block clearing (`clear_thinking_20251015`), the Claude API context editing strategy (beta) for managing context and prompt caching in conversations that carry thinking from previous turns.

**Step 1. Decide how far back reasoning matters.** Say the tutor should retain its thinking from the two previous exchanges.

**Step 2. Add one for the current turn.** The count includes the assistant turn in progress, so two earlier turns call for a value of 3.

**Step 3. Allow for turns with no thinking.** A short reply such as "Correct!" that contains no thinking block still uses up one of the N turns. If such replies are common, three turns may cover fewer thinking blocks than expected, and a larger value compensates.

**Step 4. Send the request.**

```python
import anthropic

client = anthropic.Anthropic()

response = client.beta.messages.create(
    model="claude-opus-5-6",
    max_tokens=16000,
    messages=[{"role": "user", "content": "Help me factor x^2 - 5x + 6"}],
    betas=["context-management-2025-06-27"],
    context_management={
        "edits": [
            {
                "type": "clear_thinking_20251015",
                "keep": {"type": "thinking_turns", "value": 3},
            }
        ]
    },
)
```

**Step 5. Account for prompt caching.** While thinking blocks stay in context, the cache is preserved. Once blocks fall outside the three-turn window and are cleared, the cache is invalidated at that point. If tool result clearing (`clear_tool_uses_20250919`) is added later, it invalidates cached prefixes when it clears content, and `clear_thinking_20251015` must come first in `edits`.